**Policy precedence of a `configs` entry**

A `configs` entry (`Configs` in C# and Go) holds per-tool settings inside a toolset. In Claude Managed Agents on Amazon Bedrock (beta), the entry's permission policy overrides the policy of its toolset. An entry may also be sent with no policy, in which case it is saved with the toolset's policy from that same request. For example, if a request sets the toolset's `default_config.permission_policy` to the value below, an entry sent without a policy is saved with `always_ask`:

```json
{"type": "always_ask"}
```